Segmenting thousands of microscope images takes days on a cell biologist's laptop, while the Linux workstation down the hall has an NVIDIA graphics card sitting idle. She already reaches that workstation over SSH.

Claude Science can put the card to work. With Claude desktop app version 19.9903 or later, Claude Science code can use the NVIDIA GPUs of a Linux machine connected over SSH. She connects the workstation from **Science** in the desktop app's sidebar and asks for the analysis, keeping her computer awake and the app open while Claude works.

Two cases call for a different request. If the machine is a cluster, or if the code can't reach the GPU, she asks Claude to use plain SSH commands for the GPU work, for example "Run the segmentation on the GPU with plain SSH commands." Those shell commands run as her, with no sandbox.